# Design note: the export prompt behind Claude's memory import

Importing memory into Claude is a three-step flow: export from the AI service you use now, open the import flow in Claude, then paste the exported text and import it. The first step takes place in the other service and relies on a prompt that Anthropic recommends. That prompt is written to gather all of your context in a single chat.

**Scope.** The prompt asks for every stored memory and for any context learned from past conversations. It names the categories to cover:

- Instructions about how to respond, including tone, format, style, "always do X" and "never do Y"
- Personal details such as name, location, job, family, and interests
- Projects, goals, and recurring topics
- Tools, languages, and frameworks
- Preferences and corrections made to the assistant's behavior
- Any other stored context

**Format.** Everything is requested in one code block so that it is easy to copy. Each entry follows this pattern:

```text
[date saved, if available] - memory content
```

**Fidelity.** The service is told to preserve your words verbatim where possible and not to summarize, group, or omit entries. After the code block, it is asked to confirm whether the set is complete or whether any entries remain.

**Customization.** The wording is a recommendation, and you can adjust it to exclude sensitive information before the import.

**Limits.** The prompt collects more than Claude may keep. Claude's memory is built to focus on work-related topics so that Claude is a more effective collaborator, and imported personal details unrelated to work may not be retained. Memory imports are also experimental, so imported memories may not always be incorporated.